`webhook-id` and `webhook-timestamp` are two headers on each Claude Managed Agents webhook delivery, and they behave differently across attempts. The first equals the payload's top-level `event.id` and stays constant for one event, while the second is re-stamped on every attempt. An endpoint can receive the same event more than once, so dedupe on `event.id`. In a Python Flask handler, with `event` returned by `client.beta.webhooks.unwrap()` and `seen_event_ids` a set of handled IDs:

```python
if event.id in seen_event_ids:
    return "", 204
seen_event_ids.add(event.id)
```